Browser toolset and computer toolset are the names of two beta classes in Anthropic's Python and TypeScript SDKs for agents that work in a web browser or on a desktop. They let Claude use applications that have no programmatic interface. In the browser, Claude navigates, reads, and interacts with pages. On the desktop, Claude sees screenshots and uses the mouse and keyboard. The developer supplies the browser or desktop and a driver that operates it.